It is late in the shift, and a claims operations specialist has just finished the first half of a review. She would like a recap and a way to stop here without losing her progress.

Step 9 of the Intake & Assessment subskill in the Prior Authorization Review skill, published in the anthropics/healthcare GitHub repository, gives her both. The skill tells Claude to display a concise completion summary covering the request ID, the member's name and date of birth, the service description, the coverage policy match, the criteria met count, overall confidence, the recommendation with a brief rationale, and the files created. Claude then asks whether she is ready to proceed to Subskill 2 (Y/N). Answering Y returns to the orchestrator, which runs Subskill 2. Answering N saves state and exits, which is the choice that fits her evening.